To stop a tool call before it runs in the Python Claude Agent SDK, the Claude Cookbook's scheduled repository reviewer returns the dictionary below, and it returns an empty dictionary when it has no objection. The decision is based on `input_data["tool_name"]` and `input_data["tool_input"]`. The function making it is async with the parameters `(input_data, tool_use_id, context: HookContext)`, and it is registered through a `HookMatcher` as a PreToolUse hook callback.

```python
def denial(reason: str) -> dict:
    return {
        "hookSpecificOutput": {
            "hookEventName": "PreToolUse",
            "permissionDecision": "deny",
            "permissionDecisionReason": reason,
        }
    }
```